`agent.turn` is called twice on a single agent in the `if __name__ == "__main__":` block of the Claude API's Python orchestration mode example. `ModeAgent` is the example's own agent loop class, and orchestration mode is its switch for fanning work out to subagents by default.

```python
agent = ModeAgent(MODEL)
print(agent.turn(task))
agent.set_mode(False)
print(agent.turn("Briefly summarize what you found above, no fan-out needed."))
```

The first call handles the task with the mode on. The second comes after the mode is switched off and requests a summary of the earlier findings.